Customers of a bike shop's repair assistant often wander off mid-chat to inspect a part. The developer sees his worker process let go of such conversations after a quiet stretch and worries that returning customers will hit a dead end.

In self-hosted sandboxes for Claude Managed Agents (beta), the worker that runs the agent's tools finishes with a session in three cases:

* The session ends.
* He stops the session's work item, the queue entry that the worker claimed.
* The session remains idle for the worker's idle limit.

His case is the third, and it leaves the session open. When the customer returns, his app sends a new event, such as a user message. A worker then claims the session, either the same one or another, and downloads the attached memory stores again.